The `imagePullSecrets` key in `values.yaml` names the pull Secret for a Helm deployment of a Claude Enterprise MCP tunnel that runs images you built for a forward proxy. Those images are your versions of `tunnel-gateway` or `tunnel-client`, with the proxy's certificate authority (CA) added and pushed to your own registry. Listing the Secret is one of two jobs: the Secret itself has to be created before you deploy.